To get a process fix that suits a nonprofit's needs and limits, the problem is documented before Claude designs anything. In Claude.ai, Claude builds a planning template as an artifact (a fillable form), the user records the workflow challenge in it, and the finished document is handed back to Claude for solution design. Claude Academy calls this sequence of requesting, completing and returning a template the workflow improvement planner.